**`--allowedTools` and allow rules**

`--allowedTools` is the flag that passes allow rules to `claude -p`, Claude Code's non-interactive run. An allow rule names a tool call that is approved in advance, so the call isn't denied for lack of approval. This command pre-approves `npm test` through the Bash tool:

```bash
claude -p "run the test suite" --allowedTools "Bash(npm test)"
```

An Agent SDK program does the same through the SDK's allowed-tools option. The alternative to listing calls is starting the run in auto mode.